Reading a flagged session from beginning to end takes two actions inside a Claude Managed Agents risk detection finding. An administrator checking how a support triage agent came to follow hidden ticket instructions might want more than the evidence that the finding displays. The first action is to open a transcript excerpt in the finding. The second is to click the control named **Open session**.